A catering company deploys the same Go menu-drafting service for two regional teams, and each team has its own workspace on Claude Models on Google Cloud (Anthropic managed). Today the developer edits a constant and rebuilds the binary for each team.

The Anthropic Go SDK's client for this platform, which is in beta, offers two ways to name the workspace. The client lives in `github.com/anthropics/anthropic-sdk-go/v2/googlecloud` and is created by passing a `googlecloud.ClientConfig` value to `googlecloud.NewClient(ctx, cfg)`. The workspace ID can be set in code through the config's `WorkspaceID` field, or outside the code through the `ANTHROPIC_GOOGLE_CLOUD_WORKSPACE_ID` environment variable.

The variable suits this case, because one binary can run in both deployments with a different value in each:

```bash
export ANTHROPIC_GOOGLE_CLOUD_WORKSPACE_ID="your-workspace-id"
```

Anthropic's "Project, location, and workspace resolution" guide describes how the client resolves the workspace ID.